The same abandoned experiment kept returning to Noor's list of Claude Code jobs. She deleted it, it disappeared, and some time later the row was back, so she ended up deleting it again and again.

Noor was using agent view, the research-preview screen opened with `claude agents` that shows background sessions, the conversations that keep running without a terminal attached. The supervisor, which stops and restarts those sessions' processes, keeps a session list, and a deleted session could stay on it and reappear after a supervisor restart. Claude Code v2.1.206 fixed this. Deleting a session with `Ctrl+X` in agent view or with `claude rm` from the shell began also clearing it from the supervisor's session list, so the row no longer reappeared after a supervisor restart. Either deletion method gave Noor the lasting result on that version.